**Resuming repeatedly without looping forever**

A paused Agent Skill can pause again, so Python code for the Claude Messages API re-examines `response.stop_reason` after each call. While it reads `pause_turn`, the code adds `{"role": "assistant", "content": response.content}` to `messages` and repeats the request with unchanged Skills and tools plus `"id": response.container.id`. A ceiling of ten continuations, stored in `max_retries`, bounds the process.

```python
skills = [{"type": "custom", "skill_id": "skill_01AbCdEfGhIjKlMnOpQrStUv", "version": "latest"}]
tools = [{"type": "code_execution_20250825", "name": "code_execution"}]
max_retries = 10

for _ in range(max_retries):
    if response.stop_reason != "pause_turn":
        break
    messages.append({"role": "assistant", "content": response.content})
    response = client.messages.create(
        model="claude-opus-5-6",
        max_tokens=4096,
        container={"id": response.container.id, "skills": skills},
        messages=messages,
        tools=tools,
    )
```